**Where "Tool execution was interrupted before completion" comes from (Claude Managed Agents)**

*"I found an error tool result in a subagent's history that my code never wrote. It says `Tool execution was interrupted before completion. Please retry.` Who put it there?"*

The server did, in response to an interrupt. In a Claude Managed Agents (beta) multiagent session, a child thread blocked on `requires_action` is waiting on pending tool calls. When a `user.interrupt` reaches that thread, each pending call is closed with an error tool result reading `"Tool execution was interrupted before completion. Please retry."` If two calls were pending, both get closed that way.

An interrupt sent without `session_thread_id` covers every non-archived thread, so it can be the cause too. Threads belonging to a dynamic workflow run follow the dynamic-workflow interrupt rules instead.